# Questions and answers: which TypeScript Agent SDK values need caution

**Can an app trust a plugin's `version`?**
Only after validating it. In the `plugins` array returned by `reloadPlugins()`, each loaded plugin appears with its `name` and install `path`, and `version` is copied from the plugin's manifest. The plugin author decides what it says, and a manifest that declares no version produces an entry without the field.

**Are the server names in `cache_impact` safe to display?**
They are plugin-authored too, so validate them first. `mcp_servers_added` names the plugin MCP servers that a reload would register, and `mcp_servers_removed` names those it would drop, each scoped as `plugin:<plugin>:<server>`. The `cache_impact` object appears only with `held: true`, the result when `reloadPlugins({ holdOnCacheImpact: true })` holds a reload that would invalidate the prompt cache. That option requires Agent SDK v0.3.268 or later, and Claude Code executables older than v2.1.268 ignore it.

**How certain is `lsp_tool_change`?**

```typescript
lsp_tool_change: ("adds" | "may-add" | "removes" | "may-remove") | null;
```

This part of `cache_impact` says whether applying the held reload would add or remove the LSP tool, and `null` means it would do neither. When the check couldn't fully see the pending plugin set, the value is `"may-add"` or `"may-remove"`.

**Are per-server instruction token counts exact?**
No, they are estimates. MCP server instructions are usage notes that connected servers supply for Claude Code's context. The `mcpInstructions` field of `getContextUsage()` (Agent SDK v0.3.304 or later) has a `{ serverName, tokens }` entry for every connected server that supplies them, or an empty array if none does. The estimates sum to the `tokens` of the `mcp_instructions` row in `categories`, and `serverName` matches the `name` from `mcpServerStatus()`.